**Q: How thorough are citations supposed to be under datapack-builder? My reading is that every data cell needs one.**

That reading is correct. The documentation items in the final delivery checklist of the datapack-builder skill, from the investment-banking plugin in Anthropic's financial-services GitHub repository, require every data cell in the Excel data pack to be cited from its source with comments and links. A citation can point to document page numbers, URLs or data source references.

The same group of items requires all normalization adjustments, such as add-backs to EBITDA, to be explained. Assumptions must be documented with their rationale, and any data limitations must be noted.